**A builder, a static method, a constructor and a union arm**

Four typed SDKs express server evaluation of tool calls, the `auto` permission policy of Claude Managed Agents, in four idioms. Go 1.72.0+ sets an arm of the `PermissionPolicy` union: `OfAuto: &anthropic.BetaManagedAgentsAutoPolicyParam{}`. C# 12.48.0+ calls a constructor: `PermissionPolicy = new BetaManagedAgentsAutoPolicy()`. PHP 0.48.0+ uses a static method: `permissionPolicy: BetaManagedAgentsAutoPolicy::with()`. Java 2.63.0+ goes through a builder: `.permissionPolicy(BetaManagedAgentsAutoPolicy.builder().build())`. Apart from Go, whose type name ends in `Param`, the class to look for is `BetaManagedAgentsAutoPolicy`.